Before approving a proxy change, security reviewer Kwame raises an objection. The plan puts a sister agency's tenant ID on the allowlist for a joint project, and he fears that every employee on the network will suddenly be able to get into the sister agency's Claude for Government tenant.

That cannot happen. Tenant restrictions in Claude for Government work through the `Anthropic-Allowed-Tenant-Ids` header, which a proxy fills with the tenants reachable from its network, and a restriction can only narrow access. A user still needs valid credentials for a tenant on the list. The header never grants access to a tenant the user does not already belong to. Adding the sister agency's ID means that people who already hold accounts there are not refused on Kwame's network. Employees without such an account gain nothing from the entry.